**Handoff memo: adding file handling to our AI security server**

You are taking over the server that answers our Inference hooks prompt checks. Next it must answer file checks, a beta for Claude Enterprise organizations that asks the server about a file a member uploads on claude.ai before the file is stored or reaches Claude.

**Where requests arrive.** File checks use the endpoint and signing secret that prompt checks use. The **Failure handling** setting is shared too.

**What arrives.** The request is called a file frame. It describes three things:

- The file: metadata and sensitivity labels, plus the content only if **Send file content** is on.
- The member: ID, email address and group names, each one when available. Write rules that tolerate a missing value.
- The origin: the app that the member used, and a conversation ID if the app sends one.

Rules based on Microsoft Purview sensitivity labels (MIP labels) can run without the full file, so **Send file content** can stay off for them.

**What we return.** The verdict is `allow` or `deny`. With `allow`, the file proceeds as usual. With `deny`, that upload is refused, and Anthropic neither stores the file nor passes that upload to Claude. One caveat: an app can send a file's text with the message and also upload a copy, and denying the copy might not stop the text.

**What the member reads.** Usually our `deny_reason` appears first, then the organization's custom blocked prompt message, so write them to read well in that order. Some screens and older app versions can show a general error or no text. The refused file isn't sent, and the member might need to remove it before sending what they typed.